A request worded "pay [name] $500 for [work]" does not result in anything being paid when it goes through the Wingspan plugin for Claude. What gets created in Wingspan is a draft payable, meaning a new obligation to pay a contractor. Phrases such as "record these payments" and "log a payment" are handled the same way. The component responsible is creating-draft-payables.